**Code review question: this patch adds `get_forecast` by name on turn six, and the name appears nowhere else. Is that a bug?**

*We use the Claude API's mid-conversation tool changes beta on Claude Opus 4.8.*

It is. A `tool_addition` whose `tool` is a `tool_reference` only names a tool and cannot introduce a brand-new one. The named tool has to be declared in `tools[]` up front. If it should start hidden, set `"defer_loading": True` on that declaration, shown here in Python:

```python
{"name": "get_forecast", "description": "Get 5-day forecast",
 "input_schema": {"type": "object", "properties": {"city": {"type": "string"}}},
 "defer_loading": True}
```

By-reference additions follow this rule under both beta headers, `mid-conversation-tool-changes-2026-07-01` and `inline-tools-2026-09-15`. Only `inline-tools-2026-09-15` also accepts a full definition inside the block, and Bedrock Mantle and Vertex do not offer that header.